# Who Enforces a PHP Constraint: the API or the SDK?

When you use structured outputs (responses from Claude that follow a JSON schema) through the Anthropic PHP SDK, the `#[Constrained]` attribute accepts several keywords, and they fall into two groups with different enforcement points. Knowing the group tells you whether a rule is part of the schema that the Claude API receives or is checked afterward in your application.

| Keyword | Group | What happens |
| --- | --- | --- |
| `description`, `format`, `const`, `itemClass` | API-enforced | Included in the schema that is sent |
| `minItems` (0 or 1 only) | API-enforced | Included in the schema that is sent |
| `minimum`, `maximum`, `multipleOf` | SDK-validated | Stripped, added to the description, checked on the response |
| `minLength`, `maxLength` | SDK-validated | Stripped, added to the description, checked on the response |

Use these questions to place a requirement:

- **Does a string need a shape such as an email address?** Use `format`, which goes to the API.
- **Must a list of objects be non-empty?** Use `minItems: 1`. API enforcement of `minItems` covers 0 and 1 and no other value.
- **Must a number fall in a range, or a string have a bounded length?** Use the numeric or length keywords, and expect the PHP SDK to perform the check once the response arrives.

One attribute can mix both groups:

```php
#[Constrained(description: 'Age in years', minimum: 0, maximum: 150)]
public int $age;
```

Here `description` is sent as a schema keyword. The bounds 0 and 150 are removed as keywords, appended to the field's description text, and validated by the SDK against the returned value.